hubspot-deals-and-forecast is the deal analysis skill in HubSpot Skills - Automations.app, a plugin of Agent Skills listed in the Claude marketplace. As its listing describes it, the skill analyzes five aspects of deals in HubSpot: deal pipelines, stage aging, win rates, forecast categories, and amount quality. It falls within the plugin's broader coverage, which names sales pipelines among its areas.